**Q: What do I need to connect Limble CMMS to Claude for Manufacturing?**

Limble's vendor MCP server, at `https://mcp.limblecmms.com/mcp`, is added through the plugin's `custom-connector` skill. According to that skill's known-systems reference, a Limble Super User generates an API key at Settings → Configuration → API Keys, and the secret is shown once. The client ID and secret are sent as the `Limble-Client-ID` and `Limble-Client-Secret` headers. You set them as `LIMBLE_CLIENT_ID` and `LIMBLE_CLIENT_SECRET` in the environment the connector runs in. The credentials never enter the conversation, and the reference lists the server's write scope as unconfirmed.